A newly hired associate advisor asks Claude about a client's recent transactions and gets a tidy summary. The client call is in ten minutes, and she wonders whether she can read the figures aloud as they stand.

Her firm uses the Schwab Advisor Services connector, which gives Claude read-only access to Schwab Advisor Center information. Its listing carries a warning that fits her moment: "AI-generated outputs may be inaccurate or incomplete." It then assigns the duty to check: "You are solely responsible for reviewing and verifying all responses and information." The summary is an AI-generated output even though it draws on Schwab data, so it may contain errors or leave something out. The responsibility for verifying it is hers alone under those terms, so she reviews the figures before quoting them to the client.